**Can I start a Claude conversation on the 5-minute prompt cache and bump it to 1 hour later if the user turns out to be slow?**

Switching has a one-time cost, so choose the duration when the conversation starts. In Anthropic's test, a conversation was cached at 5 minutes and a turn was then added at the 1-hour duration. That first 1-hour turn wrote the whole prompt to the cache again.

On Claude Opus 5.5 with a 100,000-token prompt, the re-write cost $0.80 USD. A turn that read the cache cost $0.02 USD of input. To pick up front, count the gaps between consecutive requests in your conversations and see how many fall between 5 minutes and an hour.